Marisol, a bookkeeper at a small crypto fund, asks Claude Code whether her TRES wallet balances are correct. She has her DeBank key copied and is about to paste it into the conversation.

She does not need to. The tres-asset-balance-validation skill, part of the TRES Finance plugin for Claude Code, compares TRES balances with DeBank data. It tells Claude to read `DEBANK_API_KEY` from the plugin's user config and not to ask the user to paste it in chat. If the key is absent or empty, Claude is to stop and display this message:

> "DEBANK_API_KEY is not configured. Please add it via the plugin settings (obtain your key at https://cloud.debank.com)."

Marisol's next step is therefore to enter the key in the plugin settings and then repeat her request. A user without a key can get a free one at cloud.debank.com.